# How to tag Claude apps gateway traffic for your own proxy

A Claude apps gateway deployment is configured by one YAML file, conventionally `gateway.yaml`. Its `upstreams` section lists the model providers that receive inference requests. If you run a proxy in front of a provider and it routes or attributes traffic by a header, an upstream's `headers:` map supplies fixed headers for it to read.

**1. Check versions.** Every gateway replica needs Claude Code v2.1.277 or later before you use `headers:`.

**2. Point the upstream at the proxy and add the headers.** This entry reaches Google Cloud's Agent Platform (`provider: vertex`) through a proxy:

```yaml
upstreams:
  - provider: vertex
    region: us-east5
    project_id: example-prod
    base_url: https://upstream-proxy.internal.example.com/v1
    auth: {}
    headers:
      x-source: claude-apps-gateway
      x-proxy-token: ${PROXY_TOKEN}
```

`base_url` sends the traffic to the proxy, `x-source` is the header the proxy reads, and `x-proxy-token` carries a token. The headers belong to this one upstream.

**3. Format the values.** Each value is printable ASCII text with no space at its start or end. Put quotes around a number, `true`, or `false` so that YAML reads it as text.

**4. Keep secrets out of the file.** Write `${VAR}` to load a value from an environment variable, or `${file:/path}` to load it from a file. Confirm that `PROXY_TOKEN` holds a value, because a `${VAR}` that resolves to an empty value stops the gateway from starting.

**5. Decide what the proxy strips.** The provider receives these headers as well unless your proxy removes them. In this example, that includes `x-proxy-token`.